A regulator inquiry is marked "Always" for escalation in Anthropic's AI Governance plugin, with "GC + you immediately" as the placeholder recipient. The other five issues have specific triggers. Data exposure or model failure affecting customers sends up a vendor AI incident, and a policy violation with legal exposure sends up employee AI misuse. For new use cases, the triggers are an ambiguous risk tier (standard), being outside approved categories (elevated), and a new consequential AI product, biometric use or automated adverse decision (high). All appear in the escalation matrix of the `ai-governance-legal` practice profile template.